**Anthropic's argument that AI's effect goes beyond efficiency**

Anthropic's Enterprise AI Transformation Guide for Life Sciences holds that "the deeper change goes beyond efficiency." By its account, AI-first life sciences organizations bring therapies to patients faster and catch safety signals earlier. They also draw out insight buried in decades of clinical and real-world data. For staff, the guide says that such organizations free every scientist to focus on discovery and every regulatory team to build stronger submissions.